Finding `null` where refusal details would be leaves the question open in Claude Managed Agents. Every turn that wasn't refused reports `null` for `stop_details` on the `session.status_idle` event, but a turn stopped by a safety classifier can report the same thing. Code that reads `null` as "no refusal" can miss refused turns, so it should also test whether `stop_reason.type` is `"refusal"`. This holds for the Managed Agents beta of streaming refusals on the Claude API and Claude Platform on AWS.